**Can I jump to `page=3` when listing Claude Enterprise increase requests?**

*Calling raw HTTP, no SDK.*

`page` doesn't take a page number. In the Spend Limits API, `GET /v1/organizations/spend_limit_increase_requests` and `GET /v1/organizations/spend_limits/effective` both paginate with an opaque cursor, a token that you pass back without editing it.

1. Send the first request. The response holds up to `limit` rows and a `next_page` cursor.
2. Send that cursor, unmodified, as `page` on the next request.
3. Repeat until `next_page` is `null`.

Keep your filters unchanged throughout, since a cursor is bound to the filters that issued it. The SDK and the `ant` CLI fetch further pages for you, with `limit` setting the page size and not the total.